**Q: One of our admins changed which Slack channels a role is allowed to manage for Claude. Does that leave an audit trail?**

Yes. The Compliance API's activity feed (GET `/v1/compliance/activities`) emits `ccr_role_channel_assignment_updated` when an org owner or admin sets or replaces the list of Slack channels that holders of an RBAC role may configure for Claude in Slack. RBAC stands for role-based access control.

Three fields describe the change. `role_id` is the tagged ID of the role whose assignment was written, `previous_channel_count` is the number of channels assigned before the write, and `channel_count` is the number assigned afterward. Comparing the two counts tells you whether the role gained or lost channels overall. To see only these events, filter by type:

```
GET /v1/compliance/activities?activity_types[]=ccr_role_channel_assignment_updated
```